**Q: Can a Claude Code hook block the shell commands that a skill runs inline when it loads?**

Yes. Claude Code 2.1.332 (November 25, 2026) added a hook event named `PreSkillShellCommand` for this purpose. A hook on that event can refuse the inline shell commands of a skill or a command at the moment it loads.

Check versions before you put the event in a settings file that teammates share. On Claude Code 2.1.331 and older, a settings file that names `PreSkillShellCommand` opens a dialog at start. Each person can see their installed version with:

```
claude --version
```